When Tomás, a marketing manager, showed his boss a campaign page made with Claude, she said it looked machine-made. Neither of them could say exactly why.

The aesthetics prompt in the Claude Cookbook's frontend guide (October 2025, run there with `claude-sonnet-5-5`) gives that look a name. It tells Claude that it tends to converge toward generic, "on distribution" outputs, which in frontend design create what users call the "AI slop" aesthetic. Tomás can check his page against the four hallmarks, and he can append the same list to his system prompt or CLAUDE.md file so that Claude avoids them:

```text
Avoid generic AI-generated aesthetics:
- Overused font families (Inter, Roboto, Arial, system fonts)
- Clichéd color schemes (particularly purple gradients on white backgrounds)
- Predictable layouts and component patterns
- Cookie-cutter design that lacks context-specific character
```

Explicitly calling out such defaults is one of the guide's three strategies.